**Q: I've created a memory store, an agent and an environment. Where do I plug the store in? I was looking for a memory option on the agent.**

The store attaches to the session. In Claude Managed Agents (public beta as of April 2026), you list a memory store, the container of text files that carries notes across sessions, in the `resources` array when creating the session. With the Python SDK:

```python
session_one = client.beta.sessions.create(
    agent={"type": "agent", "id": agent.id, "version": agent.version},
    environment_id=environment.id,
    resources=[
        {
            "type": "memory_store",
            "memory_store_id": store.id,
            "access": "read_write",
            "instructions": "Check it at the start of every conversation "
            "and update it whenever you learn something new.",
        }
    ],
)
```

Here `agent`, `environment` and `store` are the objects returned by their create calls. The agent is referenced by both `id` and `version`.